During a live auction, a bidding platform's assistant answers questions about lots, sending a long cached catalog with each Claude API request. It uses fast mode, the paid faster-output setting in the `speed` field. The developer's retry code is one line of logic: on a 429 rate-limit error, resend at standard speed.

That fallback may be slower than it looks. The catalog is quick to process only because it is a cached prefix, the opening part of the prompt held in the prompt cache. If fast and standard speed don't share cached prefixes, the retried request finds a cold cache on top of losing the faster output.

Two things need checking in the Fast Mode documentation: how fast mode is rate-limited, and whether the two speeds share cached prefixes. If they don't, the 429 handling should be planned around that double cost.